A custom role in Claude Enterprise can be granted access on five kinds of resource: the organization's product features, every connector, a single connector, one connector tool, or a connector OAuth scope. The Admin API expresses each grant as a pair, with the target in `resource` and the thing allowed on it in `action`, inside an object of type `rbac_role_permission`. An administrator whose Enterprise Admin API key has `read:members` retrieves these rows for a given role from `GET /v1/organizations/rbac_roles/{rbac_role_id}/permissions`.